The create-viz skill, from the Data Analyst plugin in Anthropic's knowledge-work-plugins repository, advises a descriptive chart title that states the insight and not just the metric. Its example is "Revenue grew 23% YoY" in place of "Revenue by Month". The skill also asks for readable axis labels that are not rotated 90 degrees if that can be avoided, and for legend placement that doesn't obscure data. Categories are sorted by value, not alphabetically, unless they have a natural order.